It is late in the day, and Kwame, a tech lead, remembers in the middle of a terminal session that he needs a digest of merged work in the morning. He doesn't want to work out an exact timestamp.

The Claude Code CLI creates a one-off cloud scheduled task, a prompt that runs a single time in the cloud, from a time described in natural language. Cloud scheduled tasks are in research preview on Pro, Max, Ultra, Team and Enterprise plans. Kwame types:

```text
/schedule tomorrow at 9am, summarize yesterday's merged PRs
```

A longer delay works the same way:

```text
/schedule in 2 weeks, open a cleanup PR that removes the feature flag
```

Claude resolves the phrase against the current time and confirms the absolute timestamp before saving, so Kwame can check that "tomorrow at 9am" landed on the moment he meant.